Finding out which ads are winning, which are losing, what the best ones have in common and where fatigue has set in is one job of the Whatagraph Marketing plugin for Claude. Its method is to look at the actual ad images beside their results, across Meta, Google, TikTok, LinkedIn and other channels. The item that does this appears on the plugin's Claude marketplace listing as creative-review.